# Briefing: Capacity and Trust at Adalat AI

**Subject:** How a philanthropy-funded legal-tech nonprofit in India uses Claude, based on Anthropic's customer case study.

**Where Claude is used.** Adalat AI runs two Claude deployments. One faces the public: a national WhatsApp helpline, powered by the Claude API, that gives litigants information about their court cases. The other is internal, where Claude Code speeds up engineering. The core engineering team relies on it to validate architecture, develop features, resolve bugs quickly and add another layer of code review.

**Capacity without hiring, in engineering.** Adalat AI reported gains between 50 and 200% with Claude Code. The rapid prototyping team reached up to 200%, matching the pace of a team three times as large. Around 50% was reported for the core platform and engineering teams, whose product runs daily in 20% of all courts in India. "For a philanthropy-funded nonprofit, that's an extraordinary multiplier on donor dollars," said CTO Arghya Bhattacharya, who pointed out that nonprofits are limited in how many engineers they can hire.

**Capacity without hiring, in courtrooms.** CEO Utkarsh Saxena made a similar calculation about judges. He said that a saving of even 30 minutes per judge per day, across 4,000+ courtrooms, equals adding hundreds of judges to the system with no new hires.

**Trust.** Adalat AI works with government and judicial partners and must meet their trust standards. Bhattacharya said that Anthropic's approach to data handling and privacy aligned with those standards and was one reason for choosing Claude. As he put it, "institutional trust compounds slowly and collapses quickly."